Skill 9, the Meta-Framework of the scientific-problem-selection skill in the bio-research plugin of Anthropic's knowledge-work-plugins repository, explains how to reuse its outputs in a grant or fellowship application. It advises starting with the Integrated Plan produced in Skill 8. Specific aims come from the Ideation work of Skill 1, risk mitigation from the Risk Assessment of Skill 2, and evidence of impact from the Impact Assessment of Skill 3. The timeline is drawn from the Decision Tree of Skill 5.